**`Verified` lines in the MCP tunnel release check**

A `Verified` line is what the cosign verification script for a Claude Enterprise MCP tunnel prints for each artifact whose signature and provenance both pass. The artifacts are the Helm chart, `tunnel-gateway` and `tunnel-client`. Three lines clear the release: deploy it by those digests, and copy it to a private registry if you use one. Any smaller count means the release must not be deployed, and the fix is covered under "Verification fails".